**Migration note: moving JSON output schemas to Amazon Bedrock or Vertex AI**

An application that gives Claude Opus 5.6 or Claude Sonnet 5.6 a JSON output schema (a description of the JSON that the reply must follow) depends on that schema being compiled. Each organization has a share of time for compiling schemas, and the response to using it up depends on where the model runs.

| Platform | Status when the compile-time share is used up |
| --- | --- |
| Claude API | 429, error code `schema_compilation_rate_limit_exceeded` |
| Amazon Bedrock | 529 |
| Vertex AI | 529 |

**What changes in error handling.** On the Claude API, a 529 means Overloaded: API demand is high or service capacity has been reached, and the fix is a retry with exponential backoff. After a move to Bedrock or Vertex AI, a 529 on a Claude Opus 5.6 or Claude Sonnet 5.6 request that carries a schema may instead come from the schema compilation limit. A handler that looks for this condition only among 429s will miss it there.

**What changes in the remedy.** The general fix has two forms: try again later, or reduce the number of different schemas being sent. On Bedrock and Vertex AI the error is more likely even when every request uses the same single schema, so cutting schema variety may not be enough and the sending rate should be lowered. The same caution holds for organizations with HIPAA readiness or a customer-managed encryption key.